**How do I relink an EFS Bedrock project to a different user profile?**

You can't. With Enterprise Frontier Safeguards (EFS) on Amazon Bedrock, a project that has been linked to a user profile, the record identifying your end customer to Anthropic, cannot be moved to another one. If the end customer needs a different profile, go through onboarding again and create both pieces fresh: a new user profile and a new Bedrock project.

Treat this as an exception. An end customer's profile is meant to stay the same, and when a change is unavoidable, limit it to one in any 30-day period.